# Review Checklist for a Draft Business Pulse

This checklist tests a draft Business Pulse report against the output template of the business-pulse skill in Anthropic's Small Business plugin. It covers the calendar, the closing parts and the formatting rules.

**This Week**
- The entries are meetings and deadlines, 3–5 items at most.
- Internal-only calendar noise has been removed.

**#1 Priority**
- Exactly one specific action for today is given.
- Amounts, people and deadlines are named. Wording like "review cash flow" fails the check.

**Appendix**
- All four fields below are filled in: the date window, the connectors (links to outside tools) that returned data, the unavailable ones with a reason such as an auth error or not being connected, and any TODO thresholds still set to defaults.

```markdown
**Window**: {{date range}}

**Sources pulled**: {{list of connectors that returned data}}

**Sources unavailable**: {{list with reason, e.g. "Gmail — auth error" or "Zoho Desk — not connected"}}

**Thresholds used**: {{note any TODO thresholds that are still defaults}}
```

**Percentages and dates**
- Trend percentages show one decimal, as "▲ 8.3%" does, and all other percentages are whole numbers.
- Dates in prose are human-readable and follow the owner's country convention. A US owner sees "Apr 14", and owners in most other countries see "14 Apr".
- Dates in metadata are in ISO form, such as "2026-04-14".

**Length**
- The target is one page, and two pages is the maximum. If one part of the report balloons, the template's instruction is to tighten the prose.